Evan Dreyer, who organized the Tahoe Lead Removal Project's effort to get lead cables out of Lake Tahoe, explained why accuracy mattered to the group: "We needed to maintain complete objectivity in our analysis since any inaccuracies could expose us to legal challenges." He added, in Anthropic's case study, that "Claude's capabilities were transformative for creating defensible, fact-based research."